A 20% rise in the rate at which free users became paying users followed from a 30% improvement in user satisfaction, according to Jon Noronha, co-founder of the presentation company that saw both gains. The satisfaction improvement first appeared in an A/B test against the company's existing language model, and the positive result led the team to move the new version of its app into production quickly. The company was Gamma, and the tested model was Claude 3 Haiku.